Workload Identity Federation (WIF), which lets CI jobs, servers, and clusters call the Claude API with short-lived tokens, is set up in the Claude Console by an organization admin. The admin follows the guide written for the identity provider in use, that is, the service that issues the workload's signed identity token. For GitHub Actions, the guide is titled "Use WIF with GitHub Actions".